Subsection 10.1.1, Informed Consent Process, of the NIH/FDA clinical protocol template in the anthropics/healthcare clinical-trial-protocol skill describes how participants' informed consent is obtained and documented. The template allows one shortcut: a statement referencing compliance with NIH Human Research Protections Program policies and procedures is adequate for this subsection. That allowance applies to NIH Intramural Research Program studies only.